**skill-creator in Cowork and Claude Code**

When `skill-creator` runs in Cowork or Claude Code, this Anthropic skill for testing other skills goes beyond what it does in chat. Besides running your custom skill on the test prompts, it runs those same prompts without the skill to produce a baseline. Everything runs in parallel. The results include pass rates, timing, and token counts, so the two sets of runs can be compared. In Claude Code, you install `skill-creator` as a plugin.